An interior-design chat tool swaps its stored history for a summary every time a long session gets condensed. One day the code cleared a client's whole history although no summary had been written.

The tool pauses threshold compaction, a beta Claude Messages API feature (header `compact-2026-01-12`) that returns its summary in a `compaction` block. That block can arrive with `content` equal to `None`. Replace the history only when the block exists and has content; otherwise continue the request with the full history. In this Python SDK code, `preserved_messages` holds the recent turns being kept:

```python
if compaction_block is not None and compaction_block.content is not None:
    messages.clear()
    messages.extend(
        [{"role": "assistant", "content": [compaction_block]}] + preserved_messages
    )

if compaction_block is not None:
    response = client.beta.messages.create(
        betas=["compact-2026-01-12"],
        model="claude-opus-5-6",
        max_tokens=16000,
        messages=messages,
        context_management={"edits": [{"type": "compact_20260112"}]},
    )
```

The second `if` runs with or without a summary.